Dmitri works on a sophisticated coding assistant and has designed a Model Context Protocol (MCP) feature that performs beautifully in his lab, where client, server and model are all highly capable. Then a hobbyist tries it with a bare-bones client, and the whole exchange fails.

The MCP design principle that covers this failure is "interoperability over optimization." MCP runs across clients, servers and models of widely varying sophistication, so it favors features that degrade gracefully over features that only work when every participant is equally capable. Dmitri's design falls in the disfavored group. To fit the principle, he reworks it so that a simpler participant gets a reduced but working experience. If he chooses to keep the all-or-nothing design, his Specification Enhancement Proposal (SEP) should say that it cuts against this principle and argue why.